**Q: I wired all of Claude's questions in my Claude Agent SDK app to radio buttons, since multiple choice means pick one. Right?**

Not always. Each question that Claude sends through the `AskUserQuestion` tool has a `multiSelect` field, and when its value is `true` the user may select several options. Read the field per question, because one `questions` array can mix both kinds. This question allows more than one pick:

```json
{
  "question": "Which sections should I include?",
  "header": "Sections",
  "options": [
    { "label": "Introduction", "description": "Opening context" },
    { "label": "Conclusion", "description": "Final summary" }
  ],
  "multiSelect": true
}
```

Here your interface should let the user choose Introduction, Conclusion, or both.